A freelance developer has been hired to build a call-quality tracker for a client that runs on Zoom. He has the partner-built Zoom plugin for Claude installed, from Anthropic's knowledge-work-plugins GitHub repository, and wants to know which of the plugin's skills apply to the job.

The plugin's use case for QSS monitoring names two. QSS is Zoom's Quality of Service Subscription, which supplies near real-time quality telemetry. The **webhooks** skill is needed to receive QSS events, which matters because Zoom delivers QSS data as webhook events. The **zoom-rest-api** skill is needed for the QSS API endpoints. So the developer turns to webhooks for the incoming event stream and to zoom-rest-api for anything that calls the QSS API.